**Does the Signeasy plugin for Claude have anything at the account or workspace level, or only per-contract tools?**

It has three tools at that level. The Signeasy listing in the Claude marketplace names two account tools, `signeasy_get_account_info` and `signeasy_get_account_summary`, and one workspace tool, `signeasy_list_workspaces`. They appear in the same tool list as the plugin's tools for contracts, documents, templates and signature requests. Note that account information and the account summary are listed as separate tools, and the workspace tool is named as a list operation.